Even an empty `SOFTWARE\Policies\Claude` or `SOFTWARE\Policies\ClaudeCode` registry key (`HKLM` or `HKCU`), or an empty directory for Claude Code's `managed-settings.json`, tells Claude Desktop that an administrator is present. So does any Claude Desktop profile or policy in a managed location (per-user included), bootstrap server or Enterprise Admin Console configuration, or a file, profile, or policy in the device's Claude Code policy locations. MDM enrollment by itself, server-managed settings, and managed settings on the SSH host or WSL distribution don't. Given such a sign, or when checking is impossible, an unset or empty `remoteFileDownloads` restricts remote downloads to `limited`.